A teammate who sees Claude in a Slack channel can mention `@Claude` with a task and won't be billed personally, because the organization pays for work done in channels. Every member of that channel has the same ability unless an Owner has limited who can use Claude. A teammate who doesn't see Claude there yet needs an Owner in their Claude organization to run setup. This shared, organization-billed way of working in Slack is Claude Tag, included with Team and Enterprise plans.